**What should a small business keep away from AI automation?**

High-stakes decisions, emotionally sensitive situations and anything needing complex judgment. Those three make up the category "Human should handle" in Claude Academy's AI Fluency for Small Businesses course, which sorts repetitive business tasks by how appropriate they are for AI. The course gives three examples: resolving a complaint, negotiating a contract and handling a service failure. Tasks in this group aren't in the running when you pick something to automate, because the course has you choose only from its other two categories, "AI can handle" and "AI can assist, human decides".